Onboarding for a newly acquired animation studio is stuck on step one. The parent company's script wants to register the studio's Slack workspace before enabling `#storyboards`, but every check on that workspace returns `404`.

The script can go straight to the channel. The Claude Tag API, a beta available only to Claude Enterprise organizations, accepts a Set Up Slack Channel request in a workspace that the organization owns only through a Slack Enterprise Grid (several workspaces under one company), even when that workspace isn't set up yet. The request needs Slack's own workspace ID and channel ID.

As a side effect, the workspace gets set up too, with no settings. No other endpoint sets up a workspace, and no endpoint removes one. Ownership through the Grid requires an active Grid connection, and it excludes any workspace that another organization has connected.